**Two deploy scripts edit the same agent. What does the loser of that race see?** *I'm guessing a 400 with some "version mismatch" wording I can grep for.*

Expect HTTP 409, and skip the grep. In Claude Managed Agents (beta), a request that conflicts with a resource's current state is answered with status 409 and the error type `conflict_error`. Updating an agent with a stale `version` is an example, so a script that sends an outdated `version` gets this response. A 400 `invalid_request_error` means something else: a malformed request or missing required parameters.

Branch on the status code 409. The `message` inside the error body is not safe to match against, because its text can change and a string comparison would then stop detecting the conflict.